**Q: How do I install the ICD-10-CM Coding Skill? Who's it for?**

The ICD-10-CM Coding Skill is meant for payers and providers. It turns clinical notes into claim-ready ICD-10-CM diagnosis codes, and you get it by installing the Claude for Healthcare plugin that contains it. Run these two commands in order:

```
/plugin marketplace add anthropics/healthcare
/plugin install healthcare@healthcare
```

The first command adds the anthropics/healthcare marketplace and the second installs the plugin, which includes `skills/icd10-cm`. Skills in the plugin load only when relevant, so you install once and use what applies to you. The plugin is experimental and intended for evaluation against test/sandbox systems; it is not validated for clinical use.